An IT admin, Kwame, learns that a developer shipped past the team's release check without touching the shared repository. The check was a Claude Code hook, a script that runs before Claude acts and can allow, ask, or block, and it lived in the project's `.claude/settings.json`.

That file, kept in Git, is the right home for team hooks, but an engineer can switch off a gate stored there, for example with `disableAllHooks` in their local settings. Non-negotiable hooks belong in managed settings, which the platform or IT admin owns. An engineer's own settings can't switch off a gate placed there.

Kwame should not treat the move as airtight. The gate script's own limits still apply, such as running with the environment of the session that starts it, and so do limits in how the managed settings are delivered.